**What would small Python functions for adding turns to a Claude API message history look like?**

Each function builds a dictionary tagged with a role and appends it to the list you pass in:

```python
def add_user_message(messages, text):
    user_message = {"role": "user", "content": text}
    messages.append(user_message)

def add_assistant_message(messages, text):
    assistant_message = {"role": "assistant", "content": text}
    messages.append(assistant_message)
```

The two differ only in the role: `"user"` marks what the person said, and `"assistant"` marks what Claude replied. Both change the `messages` list in place, so there is no return value to capture. Call `add_user_message` before a request and `add_assistant_message` once Claude's answer arrives. The Anthropic API stores no history, so this list is what you send in full with every request.